Infor's plugin for Claude lets teams make changes in Infor from Claude, and Anthropic illustrated it with a hypothetical delayed shipment in its Claude for Manufacturing announcement. If a steel shipment slips by two weeks, a buyer can ask Claude which customer orders are affected and how much steel other sites have. Once the buyer approves, Claude can release a purchase order to another supplier and reschedule the affected production in Infor. Claude's access follows the buyer's Infor permissions.